Tekton, a 3D reconstruction platform from the Claude Opus 4.8 Build Day hackathon, lets a user click any component of a building model to see where the detail came from and why it was placed there. The team's term for this is an "evidence chain," which runs from source material to verified model. Holly Tang and Austin Burgess built Tekton for academic validation, restoration work and cultural preservation, and they started with Tang Dynasty architecture and the spire of Notre-Dame.